**Where platform variables go for a commerce-agents SDK agent**

To hand cloud settings to an Agent SDK agent in the commerce-agents repository from Anthropic, there is no need to copy the whole environment. The SDK lays the `env` mapping over whatever the process inherited, so listing just the platform entries is enough. Those entries must be in place before the `ClaudeSDKClient` opens. They belong in `options.env`, where `options` is the first half of the `(options, toolset)` pair that `make_options()` returns from `merchant_agent_sdk` or `shopping_agent_sdk`.

```python
from claude_agent_sdk import ClaudeSDKClient
from merchant_agent_sdk import make_options

options, toolset = make_options()
options.env.update({"ANTHROPIC_BASE_URL": "https://llm-gateway.internal.example"})
async with ClaudeSDKClient(options=options) as client:
    ...
```